**Q: I put my effort into the skill body and treat the description as a label. Does the single-agent-loop-kit agree that the body is what counts most?**

A: It says the opposite. According to Anthropic's single-agent-loop-kit, the description carries the most weight, because it is the only part of a skill the agent sees before deciding whether to load it. The kit gives three guidelines for writing one. State what the skill covers and when to load it, in the words a user would use. Hold it to a sentence or two. Make it distinct from the description of every other skill. On that last point the kit warns that two skills that sound alike will be picked at random.